**Thinking type `disabled`**

`disabled` is the thinking type that means thinking is turned off, according to the Claude platform's beta Models API reference. Its entry in `BetaThinkingTypes` is false exactly when a request that sends it gets a 400 from that model, and it is true on a model that does not support thinking. A request that sends `disabled` can still be rejected for another reason, such as an effort level the model does not allow with thinking off.